Is a transcript still retrievable after the Claude Compliance API answers a session request with 404? Look for the session in its list. Absence means no: a cloud (remote) session was deleted, while a session from a user's machine (local) has aged past retention or left the organizations your key can read, and that local ID should come out of the queue. Check local IDs with `GET /v1/compliance/apps/sessions/local`, and check remote IDs along with their `status` using `GET /v1/compliance/apps/sessions/remote`.